# Design note: reading 401 errors when Claude Code runs through an LLM gateway

**Context.** The team sets `ANTHROPIC_BASE_URL` so that Claude Code sends its requests to an LLM gateway, which passes them to an upstream service. That routing changes how a `401` should be read.

**Who wrote the message.** On a direct connection, `Please run /login · API Error: 401 Invalid authentication credentials` comes from Anthropic. It says that the credential's format was recognized but the account or organization behind it was rejected: the credential was recently revoked, the organization was disabled or removed the user's access, or the account was deactivated. Token expiry is not the reason. The first diagnostic step is `/status`, because the active credential may be the saved login or an approved `ANTHROPIC_API_KEY`, and each is repaired differently.

Behind a gateway, the text that follows `401` is the gateway's own message. Running `/login` has no effect on it. The developer has to correct the credential that the gateway expects.

**Tool search compatibility.** A correct gateway credential may still not clear the error. By default, Claude Code uses tool search, which adds three things to its requests:

- `defer_loading` fields on tools
- `tool_reference` blocks
- the `anthropic-beta` header that enables them

If every request fails with a `401` once the gateway has the right credential, check that the gateway and its upstream both accept these tool search fields.

**Version dependency.** Before Claude Code v2.1.304, tool search was off behind a gateway unless it was turned on with `ENABLE_TOOL_SEARCH`. A gateway that was tested only with those earlier releases, without that setting, was not tested against the tool search fields.

**Order of checks.** Confirm where `ANTHROPIC_BASE_URL` points, fix the gateway credential, and then verify tool search support on both hops.